# CDK Context Variables in the Long-Horizon Coding Agent Demo

The AWS resources of Anthropic's `riv2025-long-horizon-coding-agent-demo` (an archived AWS re:Invent 2025 project that receives no further updates) are defined in a CDK stack, the file `infrastructure/lib/claude-code-stack.ts`. Editing that file requires a CDK deploy but no Docker image rebuild. Agent-side files behave in the opposite way: `prompts/`, `claude_code.py`, `bedrock_entrypoint.py`, `src/*.py` and `frontend-scaffold-template/` need a new image and no CDK deploy.

The stack is parameterized by context variables, which are values supplied at deploy time in the form `--context key=value`. There are seven.

| Variable | Default | Role |
|---|---|---|
| `projectName` | `claude-code` | Prefix for all AWS resource names |
| `environment` | `reinvent` | Environment suffix that affects secret paths and the stack name |
| `logRetentionDays` | `7` | CloudWatch log retention period |
| `vpcId` | creates a new VPC | Uses an existing VPC instead |
| `agentCoreRoleName` | none | Existing IAM role name for AgentCore |
| `githubActionsUserName` | none | Existing IAM user for GitHub Actions |
| `agentRuntimeId` | `YOUR_AGENT_RUNTIME_ID` | AgentCore runtime ID, used for log group config |

The first three control naming and logging, and each has a concrete default. The other four identify a network, a role, a user and a runtime. AgentCore here means AWS Bedrock AgentCore, the service on which the agent's container runs. Leaving out `vpcId` makes the stack create a new VPC. The two IAM variables have no default, and the default of `agentRuntimeId` is only a placeholder string.